**Q: We haven't hooked up our identity provider to Claude for Government yet. How does anyone log in? Can regular staff get in for now?**

Regular staff can't yet. Until single sign-on is connected in a Claude for Government tenant, only two groups can sign in: tenant administrators and Primary Owners.

They do it with an emailed link. Request one on the sign-in page, and the page emails you a link that works a single time. That is how you get in to run the tenant setup wizard, whose Single sign-on step connects your identity provider. Members can't sign in until that connection is made.